# Troubleshooting Claude Code with GitHub Enterprise Server

These entries apply to Team and Enterprise organizations that connect Claude Code to GitHub Enterprise Server (GHES), a self-managed GitHub instance, through a GitHub App.

**You added a missing permission to the app, but an installation doesn't have it.**
Editing the app's settings on the GHES instance is the right way to add missing permissions or webhook events, but it is half of the job. An owner of each installation gets an approval request from GitHub, and the old permissions stay in force until it is approved.

**During manual setup you have no webhook URL to give the app.**
The URL exists only after the connection is saved, because Claude generates it at that moment. Click **Add configuration**, open **More options** on the connection, and choose **Copy webhook URL**. Paste it into the app's webhook settings on GHES. The webhook secret there must match the one entered in the form.

**Anthropic-hosted sessions can't clone, or review comments can't be posted.**
Both depend on Anthropic infrastructure reaching the instance. If a firewall protects GHES, allowlist Anthropic's outbound IP addresses.

**The repository picker can't reach GHES, although sessions run in a self-hosted environment.**
Self-hosted sessions clone from within your network by default, but the picker is a hosted pre-session flow. It runs on Anthropic's side before any session starts, so GHES must remain reachable from Anthropic infrastructure.

**`claude --teleport` doesn't load the session history.**
This command brings a cloud session into your local terminal, and it first verifies that you're in a checkout of the same GHES repository. Change to a checkout of the repository that the session used and run it again.